**A teammate told me the New Relic plugin for Claude Code is basically just a helper for writing queries. I do on-call and some Kubernetes work, so is that really all it covers?**

No, query writing is only one of five tasks named in the plugin's listing on the Claude plugin marketplace. The listing says the New Relic plugin lets you:

- investigate APM performance
- analyze cloud costs
- debug Kubernetes
- write NRQL queries
- respond to alerts

Your Kubernetes debugging and alert response are both on that list. According to the listing, all five are done from your terminal using New Relic telemetry data.